**`--base-url` has no effect when `ant` uses Anthropic-managed Google Cloud**

`--base-url` isn't used by the `ant` CLI (1.43.0 or later) on Claude Models on Google Cloud (Anthropic managed), and neither is the variable `ANTHROPIC_BASE_URL`. The override that works on this platform is `--google-cloud-base-url` or `ANTHROPIC_GOOGLE_CLOUD_BASE_URL`, and the URL given there receives the Google token. One command is also missing: the platform doesn't support `ant beta:worker`.